A session in a self-hosted Claude Managed Agents sandbox may attach memory stores, yet the file tools are normally confined to the working directory plus `allowed_roots`, with `write` and `edit` refusing paths under `read_only_roots`. You do not have to register the memory directories in those `AgentToolContext` lists by hand, and you should not count on the lists to restrain `bash`, which they leave unconstrained. The registration is done for each session by `EnvironmentWorker`.